**Learning why a Claude Code command is turned off**

A Claude Code command can be off for three kinds of reason: the provider in use, the sign-in, or an environment variable, with `DISABLE_TELEMETRY` as one example. On November 16, 2026, release 2.1.326 made such commands state the cause when run. Before that update, they had answered with the "Unknown command" message.